To test a fresh MCP tunnel (research preview on Claude Platform) at a URL like `https://<route>.<your-tunnel-domain>/<path>`, you first have to know the domain. After a Helm install with programmatic access, the cluster already has it, because the setup component saved it in the Secret named `mcp-tunnel`. Running `kubectl -n mcp-tunnel get secret mcp-tunnel -o jsonpath='{.data.tunnel-domain}' | base64 -d` prints it in readable form, taken from the Secret's `tunnel-domain` key.